A custom logger such as pino doesn't receive every warning from the Anthropic TypeScript SDK. Warnings that a model or a `thinking` setting is deprecated take another path. No log level suppresses deprecation warnings, which can show up even with `'off'`. The function that the SDK uses for those model and `thinking` warnings is `console.warn`.

```typescript
import pino from "pino";

const logger = pino({ level: "debug" });

const client = new Anthropic({
  logger: logger.child({ name: "Anthropic" }),
  logLevel: "off" // deprecated model or thinking warnings still use console.warn
});
```